Five jobs in the Brand Voice plugin, which Tribe AI made for Claude Cowork, each have a dedicated agent. Searching platforms autonomously falls to `discover-brand.md`. Creating content that matches the brand is the work of `content-generation.md`. Sales call transcripts are analyzed by `conversation-analysis.md`, while brand documents are parsed by `document-analysis.md`. Auditing compliance and open questions is assigned to `quality-assurance.md`. All five files are stored in the plugin's `agents/` folder.